There are two ways to find where a Claude Code session stores Claude's temporary files, in the per-session directory known as the scratchpad. If you're in the conversation, ask Claude, and it can give you the exact path. If you're writing a hook, a script that Claude Code runs at a set point in the session, read the current session's path from the `scratchpad_dir` field.